**Q: We reach Claude through Microsoft Foundry today and may add AWS or Google Cloud. Will JSON-schema responses be available wherever we land?**

Yes. Structured outputs, which make Claude's response follow a JSON schema sent with the request, have stable status on Microsoft Foundry and on the AWS and Google Cloud options. The complete platform list is:

- Claude API
- Amazon Bedrock
- Amazon Bedrock (bedrock-runtime)
- Claude Platform on AWS
- Claude Models on Google Cloud (Anthropic managed)
- Claude Models on Google Cloud (Google managed)
- Microsoft Foundry

All seven are marked stable. On AWS that gives three routes, and on Google Cloud the Anthropic-managed and Google-managed offerings both qualify. The model you choose must also be one that supports structured outputs, such as `claude-opus-5-6`.